An inventory of a Claude Enterprise setup might collect organization names, types, roles, and groups, then effective settings and security posture, and finally plugin and connector data from the `GET` endpoints of the Plugins API and the beta Connectors API. Provided the Compliance API is on, one Enterprise Admin API key scope is enough for that entire list: `read:compliance_org_data`.